**Q: My Claude Code plugin ships helper scripts, and I have no idea where the plugin will end up on other people's machines. How can a command find its own files?**

Use `${CLAUDE_PLUGIN_ROOT}`. It is a special environment variable, available in Claude Code plugin commands, that resolves to the absolute path of the plugin directory. A command builds its paths on top of it:

```markdown
Read template: @${CLAUDE_PLUGIN_ROOT}/templates/report.md
```

The plugin-dev plugin's command-development reference gives four reasons the variable matters: it enables portable paths within the plugin, it lets commands reference plugin files and scripts, it works across different installations, and it is essential for multi-file plugin operations.